**How do I pick whose video I receive, and at what quality, in the Zoom Meeting SDK for Linux?**

Use the `IZoomSDKRenderer` interface, which deals with raw video. According to the Linux reference in the partner-built Zoom plugin (anthropics/knowledge-work-plugins), `setRawDataResolution(ZoomSDKResolution)` sets the resolution, `subscribe(uint32_t userId, ZoomSDKRawDataType)` subscribes to video for a user ID, and `unSubscribe()` ends the subscription. These three return `SDKError`. To read values back, `getResolution()` returns a `ZoomSDKResolution` and `getSubscribeId()` returns the user ID as a `uint32_t`.

Five resolution values are listed: `ZoomSDKResolution_90P`, `_180P`, `_360P`, `_720P` and `_1080P`. For example:

```cpp
videoHelper->setRawDataResolution(ZoomSDKResolution_720P);
```

Raw data access requires host status, co-host status, recording permission from the host, or a recording token.